**Q: I'm just getting started with the clinical-trial-protocol skill in Anthropic's healthcare plugin. What goes into the safety assessments part of the protocol it drafts?**

That is Section 8.2, Safety and Other Assessments, written during Step 4, the "Clinical Protocol Operations and Statistics" subskill of the clinical-trial-protocol skill in the anthropics/healthcare GitHub repository. The subskill tells Claude to aim for about 200 lines. It covers laboratory tests, imaging, physical examinations, vital signs, disease-specific assessments and quality control for all assessments. Electrocardiogram (ECG) and cardiac assessments are included only if the study requires them. The skill's README describes its output as a preliminary protocol that does not constitute official FDA or IRB determination or approval.